The leaked-token procedure for Claude Enterprise MCP tunnels handles a single kind of exposed token, either setup or connect. It runs through revoking the token, checking the certificates and tokens, and deploying new connect tokens, and that last step is only for a connect token leak. Wider exposure falls outside its scope: when both token kinds, stored keys, a host, an Owner's account or anything else could be exposed, check when to respond to a compromise.